**I assumed Managed Agents pauses for my approval before launching a workflow run. Where do I turn that gate on?**

No such gate exists: Claude Managed Agents (beta) has no approval step ahead of a workflow run, the background execution of a program that the agent writes to coordinate many agents. Permission policies cover the tools that the run's agents call, and they don't apply to starting the run.

What you can do is ask for a plan in the prompt:

```text
Before you start a run, describe its phases and how many agents each one runs. Then wait for my go-ahead.
```

Treat that as guidance, since the platform doesn't enforce it. To rule out runs entirely, set `workflows` to `{"type": "disabled"}` in the agent's `multiagent_20261001` block. That block type isn't available on Amazon Bedrock.